**Glossary: Terms in a `/claude-api cost-optimize` Report**

These entries cover the vocabulary of the report that ends a Claude API cost-optimization pass.

**Assumptions block.** The part that opens the report. It records scope, quality bar, baseline, platform, and which pages were fetched on which dates.

**Token profile.** The breakdown of token use that comes directly after the assumptions. Its facts about usage and cost reports are drawn from the Usage and Cost Analytics API docs, whose linked API reference pages hold the complete parameter and response schemas.

**Cost profile and plan.** The first deliverable: the assumptions, the token profile, and the chosen levers with the measured expectation attached to each, plus the levers skipped.

**Lever.** One way to reduce cost per completed task. Its type is either *free win* (no loss of output quality) or *tradeoff* (cost exchanged for intelligence).

**Savings ceiling.** One of four shortlist columns, alongside lever, type and data source. It may use only the unit tier that the underlying data supports.

**Data source.** The shortlist column that labels a ceiling as measured, from usage logs, or a code estimate.

**"No changes recommended".** The changes deliverable when no lever clears the ranking floor. It counts as success and is stated plainly, with no lever invented to fill the space.

**`/claude-api build-eval`.** The command to name when a project needs a fuller eval than the minimal recipe in the cost workflow's validation step.

**`/claude-api hillclimb`.** Given an eval and the goal "Cut cost per request", this command conducts a search of its own. The cost workflow's validation step differs in that it measures the shortlist already drawn up.